**Q: My TypeScript MCP server is written. How does the mcp-builder skill say to check that it works?**

Anthropic's mcp-builder skill gives three checks for a TypeScript MCP (Model Context Protocol) server in Phase 3 (Review and Test). Start by verifying that it compiles:

```
npm run build
```

For v2 projects, meaning those on version 2 of the TypeScript SDK (`@modelcontextprotocol/server`), run the self-check script from the skill's v2 guide against the built server. The skill lists this check for v2 projects specifically.

The third check is testing with MCP Inspector, launched with:

```
npx @modelcontextprotocol/inspector
```

More detailed testing approaches and quality checklists are in the skill's language-specific guides.